**Our onboarding notes point to platform.claude.com/workbench. Is that link still good?**

*I just joined, and the notes say the team's prompts and evals are saved there.*

Those notes describe the legacy Workbench in the Claude Console. On July 17, 2026, Anthropic announced its sunset, with access ending on August 17, 2026. The updated Workbench was at platform.claude.com/playground, and it did not support saved prompts, variables, or evals. According to the announcement, users could export any data they wanted to keep from the banner and under **Organizational Settings**, so ask your team whether someone exported that material. On August 18, 2026, Workbench was renamed playground in the Claude Console, which is the name to put in your notes along with the platform.claude.com/playground address.